An engineering manager has to estimate time and spend before approving a pilot in which many Claude agents check a short report against its supporting files. She wants one real data point.

The relevant feature is Claude Code dynamic workflows, in which Claude writes a script that coordinates subagents in the background. A Claude Cookbook sample run, published July 22, 2026 and launched from the Python Agent SDK, fact-checked 10 claims against four source files. Claude wrote a 79-line orchestration script. The last progress line showed 50 agent tool calls and 198,723 tokens, and the run finished in 1.3 minutes for $0.60.

Those figures describe a single run. Many subagents use substantially more tokens, and if a stage fails and Claude relaunches the workflow, the cost rises. For her own pilot, she can read `total_cost_usd` from the last `ResultMessage` in the `query()` stream.